**Adding error-rate and latency graphs to a postmortem**

Graphs of error rate and latency show how a service behaved during an incident's impact window. Claude Cowork can attach both kinds of graph when it drafts a postmortem, provided the right monitoring tool is connected. A team can leave this step out, since it is marked optional. The connector that brings in these graphs is Datadog.